**Q: My notes say skill scanning in Claude Desktop is a beta setting, so I've held off on managing it. Is `skillScanningEnabled` still Beta? And if that changed, did the default flip?**

Your notes are out of date on the label. In Claude Desktop v18.19841.1 (2026-12-01), the managed configuration key `skillScanningEnabled`, the setting for skill scanning, stopped being marked Beta. The release entry also covered 18.19841.0, which some computers got first.

The default did not flip. That release removed the Beta marking and left the default unchanged, so a deployment that never set the key got the same default value as before.